**What moves retention and cart size**

Retention, engagement and cart size responded more to whether an agent's answer was relevant and its task actually completed than to marginal speed gains, in the experience of Anthropic's authors with agentic commerce surfaces. Speed should therefore not be bought by giving up intelligence. Good engineering can cut end-to-end latency, and perceived latency can be lowered alongside it, because users read the time they spend watching an agent work as progress. This two-front approach is set out in "A guide to the anatomy of effective commerce agents."